**Server-side compaction, simple compaction, strip or `drop_block`**

These are the four choices for a Claude API harness whose keep-tail or background compaction breaks preserved thinking (the check, on models such as Claude Fable 5.1, that replayed thinking blocks match the history that produced them) and that is not using the `compact-2026-09-04` beta:

1. Server-side compaction or context editing, where the product can use them.
2. Simple compaction: a summary plus the new turn, with nothing older replayed.
3. The same scheme, with thinking stripped from the retained turns as a deterministic, recorded strip.
4. The same scheme, sending `drop_block` so the mismatched reasoning is dropped.